**Test plan for a manual ID token signature verifier (Sign in with Claude)**

These cases exercise code that verifies Sign in with Claude ID token signatures without a library that picks the key. The verifier reads two header fields, `alg` for the algorithm and `kid` for the signing key. It fetches keys from the `jwks_uri` in the discovery document, checks `alg`, selects a key, and verifies the signature with a cryptography library for its language. "Configured algorithm" below means the **ID token signing algorithm** on the app's **Settings** tab in the Claude Console.

| Case | Expected result |
| --- | --- |
| `alg` equals the configured algorithm, and a key matches both `kid` and `alg` | Verify the signature with that key |
| `alg` differs from the configured algorithm, with no switch under way | Reject |
| `alg` is ES256 or RS256 during an algorithm switch | Accept the algorithm and continue |
| A key matches `kid` but not `alg` | Treat it as no match |
| No key matches on the first lookup | Fetch the keys again, since they rotate |
| A key matches after the second fetch | Verify the signature with that key |
| No key matches after the second fetch | Reject the ID token |

Keep the suite easy to rerun. Signing in with Claude is a Beta Service, meaning prerelease software whose endpoints, parameters and behavior can change during the beta, and it might not be suitable for production use. It is provided under your agreement with Anthropic, such as the Commercial Terms of Service, and the Service Specific Terms.